**Our developers use Claude Code embedded inside another platform. Whose model settings win, the platform's or the ones we push as admins?**

That depends on which setting you mean. When the embedding platform (the host) sets `CLAUDE_CODE_PROVIDER_MANAGED_BY_HOST`, its model configuration takes precedence over your managed model settings.

The allowlist is the exception. If you have deployed a managed `availableModels` list, the setting that restricts which models users can select, it continues to apply on that platform. It stops applying only when the host supplies an allowlist of its own. For the specific keys and variables a host overrides, check the exceptions to managed settings precedence in the Claude Code documentation.